Four people run a boutique testing shop with steady clients but no accreditation and no published vulnerability credits. They assume Claude's expanded access for offensive work is out of reach. Red Team Access in Anthropic's Cyber Verification Program (CVP) has a route for a smaller testing firm that lacks a CVE Numbering Authority listing, full FIRST membership, a recent CVE credit, or a testing accreditation. The firm must supply all four of these: business registration at least one year old, public information about its testing services, at least two testers with offensive security certifications, and a redacted statement of work, test report, or client reference from the last 12 months. A page on its own website can describe the services. The tier requires Enterprise or the API plus the security control attestations, and approval isn't guaranteed.